The cookbook-audit style guide in anthropics/claude-cookbooks expects explanation on both sides of a code block in a notebook. Before the block is introduced, the reader should be told what it is about to do. Once it has been run, the notebook should say what was just learned. The guide gives this instruction as part of its advice on Core Cookbook Sections.